**`labels`, `X_test` and `y_test`**

`labels`, `X_test` and `y_test` are the three Python variables that the Claude Cookbook guide "Classification with Claude" (May 19, 2024) prepares for evaluating its insurance ticket classifiers. `labels` lists the distinct category names found in `train_df`, the pandas DataFrame of training data. `X_test` holds the ticket texts of the 68-example test set, and `y_test` holds their expected labels. Both come from `data["test"]`, a list of dictionaries with `"text"` and `"label"` keys.

```python
labels = list(set(train_df["label"].unique()))
X_test = [example["text"] for example in data["test"]]
y_test = [example["label"] for example in data["test"]]
print(len(X_test), len(y_test))  # 68 68
```